A platform team at a game studio connects Claude to its build tracker, asset catalog, and playtest database through an MCP tunnel in Claude Enterprise. More teams keep asking to add their MCP servers. The developer on call has two planning questions: how long the tunnel's credentials last, and how far the setup can grow. Her calendar reminders currently rest on guesses.

Both answers belong to the Limits and credentials reference page for MCP tunnels in Claude Enterprise, which documents credential lifetimes and maximums. She can set her reminders from the lifetimes listed there and check the maximums before accepting more servers.

One maximum matters for her growth plan. A route is a line that maps a name to a server's internal URL. With more than 100 routes, the tunnel client can't connect, and none of its routes work.